Every quarter, the lead developer of a veterinary appointment app opens the Claude Console and copies the list of API keys into a spreadsheet, row by row. She does similar clicking whenever a teammate moves to another project.

Claude Platform's Admin API replaces that manual routine with code. It manages an organization's members and their roles, organization invites, workspaces and their members, and API keys programmatically. Auditing API keys, managing workspace access, and automating onboarding and offboarding are its common uses, so both of her chores fit. She authenticates with an admin-capable credential, such as a Console Admin API key, and scripts the work.

The Admin API serves both Claude Console and Claude Enterprise organizations. Most of Anthropic's Admin API overview applies only to Claude Console organizations, so an Enterprise team should confirm what is available for its organization type.